**Q: I administer Claude Code for a large engineering group. I recall that enterprises can centrally allow or block MCP servers, and that SSE servers work on the native build. Can you confirm both?**

You recall both correctly, and they arrived in different releases. Claude Code 2.0.22 added support for an enterprise managed MCP allowlist and denylist, which covers the allowing and the blocking you describe. SSE MCP servers were enabled on the native build in a later release, Claude Code 2.0.30. If you are comparing installed versions against Anthropic's changelog, 2.0.22 is the number for the managed lists and 2.0.30 is the number for SSE on the native build.